**Q: I've tuned search systems for years and always chased precision first. Does that habit carry over to RAG with Claude?**

Often it doesn't. The Claude Cookbook's retrieval augmented generation (RAG) guide points out that many RAG systems prioritize high recall, meaning they retrieve as large a share of the correct chunks as possible. The reasoning is that LLMs can filter out less relevant information during generation, after retrieval has handed over its chunks.

The guide doesn't make this a universal rule. It says there is often a trade-off between precision (the proportion of retrieved chunks that are relevant) and recall, and that the optimal balance depends on the specific use case. Its own example system leans toward recall by retrieving a minimum of 3 chunks per query.